Organization Wallets is the TRES Finance report identified as `INTERNAL_ACCOUNTS`. In the TRES Finance plugin for Claude Code, the tres-report-analyzer playbook has Claude read its raw_data tab and report the total wallet count with a breakdown by type, the total fiat value across all wallets, and active vs. inactive wallets. The checklist continues with platform distribution (how many wallets per chain), any wallets with zero balance or missing a name, and recently added wallets according to Added Date.